"Can the model driving my screen ask another model for a second opinion partway through?" asks a freelance automation developer working with the computer-use-best-practices demo from anthropics/claude-quickstarts. It can, but she has to switch the feature on, since `enable_advisor_tool` defaults to `false`.

When enabled, the setting provides a server-side advisor. The executor model, meaning the one carrying out the task, can consult the advisor mid-generation. The field `advisor_model` decides which model gives the advice, and it is Opus by default.

She can keep the choice in a TOML file and point `CU_CONFIG` at it:

```toml
# config.toml, loaded with CU_CONFIG=config.toml
enable_advisor_tool = true
```

One condition applies: the advisor tool is a first-party-only beta feature, so enabling it with a provider other than `"anthropic"` raises a `ValueError` at startup.